Juno is an AI health assistant, built on Claude, that helps people with chronic illness find patterns in their symptoms, and its larger goal is diagnosis. Co-founder and CEO Marshall Gould explained the aim in Anthropic's case study on the company: "The one thing every person with a chronic illness has in common is that they were once undiagnosed."